Much of a Claude Opus 5.5 integration carries over to Claude Fable 5.2 unchanged. Messages API calls and tool use follow identical patterns, adaptive thinking is always on for each model, and forcing a tool choice draws a 400 error from either one. The model name does change. A Python assignment of `model = "claude-opus-5-5"` becomes:

```python
model = "claude-fable-5-2"
```

Other differences, such as pricing and default effort, are separate migration steps.